A solo developer is building an attendance log for a community choir's Zoom rehearsals. He wants to record who joins, who leaves and when someone starts sharing sheet music, and he keeps looking for those messages among the audio packets.

They arrive elsewhere. The Zoom plugin's RTMS connection architecture reference (partner-built, in anthropics/knowledge-work-plugins) places event notifications on the Phase 1 signaling WebSocket, the control plane of Zoom RTMS. Participant join/leave and sharing start/stop are the examples it lists.

The same signaling connection has four other jobs. It authenticates by validating the signature and establishing the session. It performs media server discovery, returning the media server URL in its handshake response. It carries start and stop streaming commands. It exchanges heartbeats (msg_type 12/13) to keep the connection alive. His attendance handler belongs on the signaling socket's messages.